Office Hours with Boris Cherny is an interview series in which Boris Cherny, the creator of Claude Code at Anthropic, talks with technical leaders about what is changing for their teams. Topics include how they build with Claude Code, how their organizations are designed, and how their workflows shift as a result. The Ramp episode is titled "Building for the model that doesn't exist yet," and its guests are Rahul Sengottuvelu, Ramp's Chief Technology Officer, and Austin Ray, a Staff Software Engineer at Ramp.